**Q: We generate very long documents through Claude's Messages API in long conversations. If a response stops partway, must we start over? Anything else we should know?**

Starting over isn't the only option: Resumable Messages continues a long response from the point where it stopped, using a resumption token.

Two other Messages API features help with long work. Message streaming delivers the response incrementally as server-sent events while it is generated. Message threads send only the new messages on each request, giving long-running agents a faster time to first token, especially in long conversations.

Check why a stream ended, too. When streaming classifiers stop a response for a possible policy violation, it ends with `stop_reason` `"refusal"`.